Redacted advisors are the only kind that certain Claude Managed Agents (beta) agents can pair with. A redacted advisor gives the agent its advice server-side and shows the client `[{"type": "redacted"}]`. The restriction covers agents on Claude Opus 5 and later, Claude Sonnet 5.5 and later, Claude Fable 5.2, Claude Mythos 5.2, Claude Fable 5.1 and Claude Mythos 5.1. For these agents, client-readable advice is not available.